**So I'm building a plugin, loading it with `--plugin-dir`, and starting Claude Code from the parent folder like always. The skills in the plugin's `.claude/skills` folder vanished. What happened?**

Claude Code 2.1.325 changed how nested skills load. A `.claude/skills` folder inside a `--plugin-dir` plugin is no longer picked up by a session that was started in a directory above it. Since you launch from the parent folder, those skills are now skipped. The fix is to start Claude Code in the plugin folder itself.